**The message `Switched to <fallback> because <model> is not available`**

`Switched to <fallback> because <model> is not available` is a Claude Code message that appears when a model isn't available to the account. It means that Claude Code retried the request on another model. `<model>` names the unavailable model and `<fallback>` names the one used for the retry. To pick a model that the account can use, run `/model`.